**Q: A plugin that scores leads and writes to a CRM must have taken Blank Metal's engineers weeks, right?**

It took far less, and the builder was Chief Revenue Officer Elli Rader. She said the first pass of the Claude Cowork lead processor plugin took about 20 minutes to build. When she spoke with Anthropic, the plugin was on its third version, with roughly an hour of total development time from the beginning. She noted that Blank Metal had also invested in using the plugin and considering how to improve it. Rader called the build a turning point: "That was the moment I realized how much Claude could actually do without me needing to loop in engineering every time I had an idea."